**Can I supply my own summarization prompt for Claude API server-side compaction? And will the summarizer see Claude's earlier reasoning?**

Yes to the first: server-side compaction has an `instructions` parameter that takes your own summarization prompt. The second depends on the kind of compaction. On models with preserved thinking, where thinking blocks are bound to the conversation that produced them (Claude Fable 5.1 and Claude Haiku 5.5 are examples), threshold compaction with custom `instructions` writes its summary without the earlier thinking. On-demand compaction, which is the beta `compact-2026-09-04`, works differently: its summarizer always reads that thinking. If the summary needs to draw on earlier reasoning and you also want a custom prompt, that difference matters when you pick between the two.